**TRES already gives me a `fiatValue` for each balance. Shouldn't the report use that for the TRES column and DeBank's price for the DeBank column?**

The tres-asset-balance-validation skill in the TRES Finance plugin for Claude Code tells Claude not to do that. It computes the fiat values in both columns from a single price source, DeBank's token price. With one price, matching amounts give a fiat delta of $0, and the fiat delta shown beside the delta % represents the actual USD value of the amount discrepancy. Mixing TRES `fiatValue` with DeBank's price creates misleading fiat deltas whenever TRES and DeBank price the token differently, because the gap is inflated by the pricing difference. The skill labels this rule critical.